**Claude Code 2.1.38: sandbox write block and heredoc parsing**

Claude Code 2.1.38, released on February 10, 2026, contained two protective changes. In sandbox mode, writes to the `.claude/skills` directory were blocked. Separately, parsing of heredoc delimiters was improved in order to prevent command smuggling. The reported write block was tied to sandbox mode specifically.